**Wiring a URL check into a TypeScript browser driver**

Rejecting an address in a TypeScript Claude browser agent takes one import, one function and one constructor option. The import path `@anthropic-ai/sdk/helpers/beta/toolsets` provides `ToolError` and the `BetaURLContext` type. The function throws when a URL fails your test, which prevents `navigate` from running. Your driver class, `MyBrowser` here, forwards its options to the beta base class `BetaAbstractBrowserToolset20260801`, and the option's name is `urlPolicy`.

```typescript
import { type BetaURLContext, ToolError } from "@anthropic-ai/sdk/helpers/beta/toolsets";

const isAllowed = (url: string): boolean =>
  URL.parse(url)?.protocol === "https:"; // not a production rule

function urlPolicy(ctx: BetaURLContext, url: string): void {
  if (!isAllowed(url)) {
    throw new ToolError(`blocked: ${url}`);
  }
}

const browser = new MyBrowser(backend, { urlPolicy }); // backend controls the browser
```